Marcus wrote an Agent SDK application that calls `startup()`, and he gave it a tight startup limit to fail fast. His project's hooks are slow, so the app now dies with `Subprocess initialization did not complete within` and his limit.

The setting involved is `initializeTimeoutMs`. An Agent SDK application stops the Claude Code process it launched when that process doesn't report ready within the limit. Marcus has two valid choices. He can keep `initializeTimeoutMs` but make it long enough to cover the whole start. Or he can leave it unset, in which case up to 10 minutes of reported hook time doesn't count toward the limit. That exclusion depends on version: before TypeScript Agent SDK v0.3.304, all hook time counted, so an older SDK needs updating first.